Reproducible dev container builds need a fixed Claude Code version, which takes two steps. The Dockerfile runs `npm install -g @anthropic-ai/claude-code@X.Y.Z` with a specific version in place of `X.Y.Z`, and `containerEnv` in `devcontainer.json` gives `DISABLE_AUTOUPDATER` the value `1` so the install does not update itself. This npm install replaces the Claude Code Dev Container Feature, since that feature fetches the newest release every time.